**Flex or grid inside the Claude button? How are the logo and label aligned?**

Inline flex. The `.claude-button` rule, used by the sign-in and Linked billing buttons of Claude Platform OAuth, centers the logo and words on both axes. These are the layout-related lines:

```css
.claude-button {
  display: inline-flex;
  align-items: center;
  justify-content: center;
  box-sizing: border-box;
  cursor: pointer;
}
.claude-button svg {
  flex: none;
}
```

The logo SVG gets `flex: none`, the box uses `border-box` sizing, and the cursor is a pointer. You may change only the button's size and its light or dark version, so keep these lines as they are. Claude Platform OAuth is a Beta Service, meaning prerelease software that can change and might not be suitable for production use.